**Q: What do I need to confirm before the ip-legal plugin lets a takedown notice go out?**

In send mode (`/ip-legal:takedown --send`), the takedown skill from anthropics/claude-for-legal ends with a warning gate that asks for four confirmations before the DMCA notice leaves:

1. You own the copyright, or you hold an exclusive license with takedown authority.
2. The accused use is not authorized, and you have checked licenses, grants and any prior consents.
3. You considered fair use as *Lenz* requires, and your conclusion is on the record.
4. Whoever has authority to sign approves sending.

*Lenz* here is *Lenz v. Universal*, 801 F.3d 1126 (9th Cir. 2015). The skill tells Claude to hold back the final output until you explicitly engage with this gate.